A developer targeting Claude Sonnet 5 through the Claude API should use the request's top-level `system` parameter for system instructions. The reason is that Claude Sonnet 5 lacks a feature that Claude Sonnet 5.5, Claude Sonnet 5.6 and several other models have: appending an entry with `role: "system"` to `messages[]` after the conversation has started. That unavailable feature is the mid-conversation system message.